**I plan my Claude work around my weekly reset time. If I use the Holiday 2026 limit reset, what does it clear, and will my schedule move?**

Your schedule stays where it is, because using the one-time limit reset from Claude's Holiday 2026 usage promotion doesn't change your usual reset times. What it clears is your five-hour usage and your weekly usage together, and your Fable usage is cleared along with them. If your plan came with the reset, you'll find it in **Settings > Usage** on web, desktop or mobile. Use it by December 24, 2026 at 11:59pm PT, since it expires otherwise.